**`thread_already_continued` (Claude Messages API)**

`thread_already_continued` is an HTTP 400 error code for Threads in the Claude Messages API. A request continues a Thread by naming an earlier response in `previous_message_id`, and each response can be continued only once. The code appears when the response named there has already been continued. To recover, the caller continues from the `id` of the Thread's most recent response. The `details` object, `ThreadAlreadyContinuedErrorDetails`, holds the same code:

```json
{"error_code": "thread_already_continued"}
```